**`prompts/list` vs `prompts/get` in MCP: which one do I call?**

They do different jobs in the Model Context Protocol, where prompts are reusable templates offered by a server.

| Method | Purpose | What comes back |
| - | - | - |
| `prompts/list` | Discover which prompts are available | An array of prompt definitions, including the arguments each accepts |
| `prompts/get` | Retrieve one prompt | An array of prompt messages |

Call `prompts/list` to learn, for example, that a travel server has a `plan-vacation` prompt and which arguments it takes. Once the user picks "Plan a vacation" and fills in those arguments, the client sends `prompts/get` to obtain the messages. Definitions come from the first method and messages from the second.